`model_request_failed_error` has two causes listed on the Claude Managed Agents errors page. On the primary thread of a session with async tools (beta), both count as stops and not as errors that end scripts. The reason is that each one is an `exhausted` error from a model request, that is, a `session.error` event whose `retry_status` type is `exhausted`. At that kind of stop on the primary thread, new calls can run and your next message leaves scripts open.